"Claude Code for Data Engineering" is an Anthropic webinar offered on demand on claude.com. Its subject is how Anthropic's own data engineering team hands much of its reactive work to Claude, meaning the unplanned investigations that follow a broken pipeline or a report of stale data. The session walks through the failure modes to watch for, and it demos the Claude Code workflows that the team says it uses every day.